`Run` is the async delegate on a C# `BetaRunnableTool`, the tool type used by the Claude API's beta tool runner. It receives `toolUse`, whose `Input` holds the arguments, and a `cancellationToken` that can be forwarded to an external call. Catching `HttpRequestException` gives you a place to log the failure and throw `BetaToolError` with the message Claude will see. `CallExternalWeatherService` stands for your own method.

```csharp
Run = async (toolUse, cancellationToken) =>
{
    try
    {
        return await CallExternalWeatherService(
            toolUse.Input["location"].GetString()!,
            cancellationToken
        );
    }
    catch (HttpRequestException ex)
    {
        // Log the failure here.
        throw new BetaToolError($"Weather service unavailable: {ex.Message}");
    }
},
```